Connecting an MCP server to a Claude Managed Agents agent means planning for pauses, because MCP toolsets hold their calls for approval by default. Your client learns of a pause from a `session.status_idle` event whose `stop_reason.type` is `requires_action`, though with async tools that event might not arrive. Work resumes only after the client replies with `user.tool_confirmation`. The same pause can be applied to other tools by choosing the permission policy responsible for it, `always_ask`.